The Claude directory submission portal shows a developer two things about a submitted plugin: its review status and any recommended changes. Approval does not set the publication date. Once a plugin is approved, the developer decides when to publish it. Anthropic offers the portal to developers on paid Claude plans as a way to submit plugins to the Claude directory.